**Get Cost Report (Claude API)**

Get Cost Report is a beta Organization endpoint of the Claude API that reports what an organization's Claude API use has cost. Amounts are given in USD, and they are aggregated into daily buckets, so costs are grouped by day. The endpoint carries the `[Legacy]` label in Anthropic's API reference.

```
GET /v1/organizations/cost_report
```